# Async tools on the Claude Messages API

A tool call is Claude's request that an application run one of its tools. In the ordinary case, each call receives exactly one result, and the conversation halts until that result comes back. When a coding agent starts a long test run and the user then asks a quick question, Claude can neither reply nor do other work until the tests finish.

Async tools, a stable Messages API feature on supported models such as Claude Opus 5.5 and Claude Sonnet 5.5, remove that halt. The application responds to the slow call immediately and delivers the real result once it's ready. Because an async call receives more than one result, the conversation continues while the tool is busy.

The exchange follows this order:

1. Claude calls the slow tool with a `tool_use` block.
2. The application starts the work and returns a `tool_result` block whose `status` is `"running"`.
3. The conversation goes on. Claude can call the application's other tools, tell the user what's happening, and answer the user's next message.
4. The tool returns, and the application sends the outcome in another `tool_result` block for the same call.
5. Claude answers.

At some point during step 3, Claude may have nothing left to do or say until a result arrives. It then calls the wait tool, which the application declares in `tools` and answers itself. Claude can also end its turn, for example to answer the user. Neither choice closes the slow call, which keeps running until a later message carries its outcome.